Midway through each conversation, a bank-branch appointment bot adds a booking tool to its tool list once the customer picks a location. The developer plans to move it from Claude Fable 5.1 to Claude Fable 5.2 and assumes the pattern will carry over.

That code deserves a look first. On Claude Fable 5.2 and Claude Mythos 5.2, launched November 9, 2026, a request that failed the prefix check returned a 400 error on every account when `prefix_mismatch_behavior` was left unset. Anthropic advised checking, before switching, whether code changes any of these:

- `system`
- `tools`
- earlier messages

The appointment bot changes `tools`, so it falls within that advice. Its developer should trace where the tool list is modified and whether requests set `prefix_mismatch_behavior` before changing the model ID.